Parcha, which builds AI compliance tools for banks and fintechs, had spent two years developing its own workflow engine and needed it to work more naturally and flexibly across its entire customer base. Anthropic's case study on the company explains the difficulty: all financial institutions need to monitor transactions and conduct customer due diligence, but each does it differently. Traditional approaches therefore led engineering teams to build rigid workflows for specific customers that were nearly impossible to adapt for others.